One overall determination may not describe every message in a Safety Case from Anthropic: a team might confirm a `cyber` violation in one message and clear another. The beta Safety Cases API lets the response judge them individually through a list with one entry per message, giving `item_id`, `determination` and `policy_category`. The category can be `null`, and for a `no_violation` entry it always is. This optional list is the `verdicts` field.